A restaurant reservation agent looks up tables through tools, and its developer has been finding out by trial and error which Claude models let it start without thinking first. On Claude Platform, the setting that turns off up-front thinking is:

```
thinking: {type: "between_tools"}
```

Test requests aren't needed to learn who accepts it. The Models API returns a `capabilities` object for each model, and `thinking.types.between_tools` inside it answers the question. When `supported` is `false`, the model rejects `"between_tools"` with a 400 error, so the agent should leave the setting out.

When `supported` is `true`, a request can still be rejected for another reason. One example is an effort level that the model doesn't allow with `"between_tools"`. After a rejection on a supported model, the effort level is worth checking.